Loading a `user`-tier module in Claude Code, such as a mod a person installed, changes how several events are handled. From then on `process.run`, `process.spawn`, `fs.write`, `fs.stat`, `fs.list`, `prompt.submit`, `agent.call`, `tool.call` and `tool.run` each run their chain. Before that load, the organization security mod's hooks on these events are treated as though they were not there. This applies to the copy of `sec-default` that is built into Claude Code.